# Code review: a Linux provisioning script for Claude Desktop on 3P

A team wants its Linux devices to stay on the versions of Claude Desktop on third-party (3P) that it distributes. Its managed configuration sets both `disableAutoUpdates` and `disableNonessentialServices` to `true`. The submitted script runs on devices that already have the standard `claude-desktop` package:

```bash
echo 'CLAUDE_DESKTOP_ADD_REPO=false' >> /etc/default/claude-desktop
```

**Comment 1: the line is correct but incomplete here.** Writing `CLAUDE_DESKTOP_ADD_REPO=false` to `/etc/default/claude-desktop` is the whole job when it happens before the package is installed. These devices already have the package, so two files must also be deleted if they exist:

```bash
echo 'CLAUDE_DESKTOP_ADD_REPO=false' >> /etc/default/claude-desktop
rm -f /etc/apt/sources.list.d/claude-desktop.list
rm -f /etc/apt/sources.list.d/claude-desktop-updates.sources
```

**Comment 2: `disableAutoUpdates` doesn't cover apt.** The standard package added Anthropic's apt repository during installation. While that repository is present, `apt upgrade` installs new versions from `downloads.claude.ai` whatever the key's value, and unattended upgrades do the same on devices that have them turned on.

**Comment 3: switching to the offline package doesn't replace the cleanup.** The offline package for Linux doesn't add the repository, so it suits fresh devices. A device that had the standard package earlier still needs that repository removed.

**Comment 4: tell users about spellcheck.** With `disableNonessentialServices` set to `true`, the app on Linux doesn't download spellcheck dictionaries, and misspelled words in a language without a dictionary get no underline. Windows devices under the same setting are affected from Claude Desktop 20.24353.0, for the languages that Windows can't check itself.